Reviewing a long Claude Code turn, Samir mostly wants three things: what he asked, roughly what was changed, and what Claude concluded. Instead he scrolls past screen after screen of tool output to reach the answer.

Focus view trims the display to those parts. Claude Code 2.1.97, released April 8, 2026, added it as a toggle on `Ctrl+O` in `NO_FLICKER` mode. The view shows the prompt, a one-line tool summary with edit diffstats (short figures on the size of the edits), and the final response. The condition matters: the toggle was added for `NO_FLICKER` mode, so Samir needs to be in that mode for it to apply. As of that release, pressing `Ctrl+O` there switched focus view on, and pressing it again switched it off.